"It loads fine in my browser," reports the volunteer who maintains a community radio station's show-notes generator, after hearing that Claude's certificates are changing. The generator, however, runs on a studio machine with its own HTTP client and network path, so the browser result proves little.

A meaningful check uses `https://code.claude.com/docs`. That address already uses P-384, the key type that the certificates for `api.anthropic.com`, `platform.claude.com`, and `claude.ai` are moving to. The volunteer should request it with the same client, the same proxy, and the same TLS settings that the generator uses for Claude API calls.

If the handshake fails with an error such as `wrong curve`, there are two fixes: enable TLS 1.3, which is recommended, or enable the P-384 curve, `secp384r1`. Existing TLS versions and curves stay enabled in both cases.